**Do I get a smaller context window if I call Claude through my Google Cloud project?**

*We're looking at Claude Models on Google Cloud (Anthropic managed). I assumed going through a cloud provider means reduced context sizes, so I was about to shrink our prompts. Do I need to?*

No. Context window sizes on Claude Models on Google Cloud (Anthropic managed) are the same as on the Claude API. This offering is the Claude API itself, run by Anthropic and reached through your Google Cloud project, with Google Cloud handling access and billing. The limit is set per model, so look up the context window of the model you plan to call and use that figure. A prompt sized for a model's window on the Claude API needs no trimming for the same model here.